`caller` is a field on the browser tool use blocks of the Claude Messages API, such as `BrowserHoverToolUseBlock` and `BrowserKeyToolUseBlock`. Its type is `ToolUseCaller`. The field states which party invoked the tool call, and there are two possibilities: the model directly, or a server tool acting on the model's behalf.

```
caller: ToolUseCaller
```